When a user types `@` and then `src/comp` in the Claude Code prompt, a custom autocomplete command gets that partial path as JSON on stdin, in a field called `query`:

```json
{"query": "src/comp"}
```

The expected reply is plain text on stdout, one file path per line, such as `src/components/Button.tsx`. No more than 15 paths are displayed, however many the command prints. This input and output contract applies to the command set in the `fileSuggestion` setting.